While writing a server for a library catalogue, Mei plans to stash each client's version and supported features in a side table so that she can look them up later. She also wonders what every one of her replies has to contain.

In version 2026-07-28 of the Model Context Protocol (MCP), both answers are in the messages themselves. Every request carries the protocol version and the client capabilities in its `_meta` field, as in this excerpt:

```json
"_meta": {
  "io.modelcontextprotocol/protocolVersion": "2026-07-28",
  "io.modelcontextprotocol/clientCapabilities": { "elicitation": {} }
}
```

Every result, in turn, has a `resultType` field:

```json
"result": {
  "resultType": "complete"
}
```

Mei can read the version and capabilities from each incoming request, and she includes `resultType` in each result her MCP server sends, alongside the result's other fields.